**Code review: a feature-to-version table for the Anthropic Python SDK**

A pull request added this table, which records the first Anthropic Python SDK version that offered each feature the application uses:

```python
FIRST_VERSION = {
    "structured outputs via output_config": "0.73.0",
    "raw JSON schema in messages.stream()": "0.76.0",
    "binary request streaming": "0.76.0",
    "tool runner with server-side tools": "0.68.0",
    "error type on APIStatusError": "0.87.0",
    "stop_details on messages": "0.87.0",
}
```

**Structured outputs: change requested.** Version 0.73.0 (2025-11-14) added structured outputs as a beta. The switch to sending the message format in `output_config` rather than `output_format` happened in 0.77.0 (2026-01-29), the release that also added Structured Outputs in the Messages API. This entry names `output_config`, so it should read 0.77.0.

**The two streaming entries: approved.** Version 0.76.0 (2026-01-13) allowed a raw JSON schema to be passed to `messages.stream()` and added binary request streaming to the client.

**Tool runner: change requested.** Tool running helpers first appeared in 0.68.0 (2025-09-17), but the tool runner gained support for server-side tools only in 0.76.0 (2026-01-13).

**Errors and stop details: one fix.** The error type field on `APIStatusError` is correctly dated to 0.87.0 (2026-03-31). Structured `stop_details` on message responses came one day and one version later, in 0.88.0 (2026-04-01).

The corrected table:

```python
FIRST_VERSION = {
    "structured outputs via output_config": "0.77.0",
    "raw JSON schema in messages.stream()": "0.76.0",
    "binary request streaming": "0.76.0",
    "tool runner with server-side tools": "0.76.0",
    "error type on APIStatusError": "0.87.0",
    "stop_details on messages": "0.88.0",
}
```

With these fixes, the highest entry is 0.88.0, which becomes the application's minimum version.